**`memory_store` resources on cloud and self-hosted environments**

A `memory_store` resource links a Claude Managed Agents session to a memory store, the beta feature that keeps text documents across sessions. Cloud environments and self-hosted environments use the same attachment method: an entry in the session's `resources` array at creation. For self-hosted environments, `memory_store` is the only resource type accepted. Two platforms are exceptions: on Claude Platform on AWS and on Claude Models on Google Cloud (Anthropic managed), sessions on self-hosted environments can't use memory stores.